Organization-level web search and web fetch settings live on the Claude Console's Capabilities page (`https://platform.claude.com/settings/capabilities`), and Claude Managed Agents sessions are subject to them. If an admin turns one of the tools off there, each call to that tool, `web_search` or `web_fetch`, returns an error result to the agent. The session does not end because of it; it continues.